Before a meeting with counsel, an HR business partner at a hospital supply distributor wants to know what facts to gather about a warehouse consultant the company plans to bring on next quarter. The intake of the worker-classification skill in Anthropic's employment-legal plugin, which analyzes proposed engagements before work starts, gives her the outline. Claude's questions cover six areas.

The work is what the person will do. Control concerns hours, location and direction. Economics concerns pay, equipment, exclusivity and risk. The arrangement is the intended structure, contract and length. The purpose(s) of the classification are the legal ends it must serve, such as federal payroll tax or state wage/hour. Jurisdiction means where the person will physically perform the work. The skill's intake asks for as many answers as possible, on the reasoning that a more complete picture makes the analysis more accurate.